`egress.gateway_enabled` and `mcp.allowed_hostnames` are each tied to a startup failure on a self-hosted Claude Managed Agents server. Unless `egress.gateway_enabled` is `true`, the server doesn't start when any other egress gateway setting is set, including `egress.allowed_hostnames` and `egress.swap_header_names`. In `mcp.allowed_hostnames`, the list of MCP servers that the server can connect to, one host can't appear both alone and as `host:port`. Writing it both ways also stops the server from starting.